**Q: My understanding is that account research in the Common Room plugin sticks to my own segments unless I tell it otherwise. Correct?**

Yes, that is the default. Step 0 of the account-research skill in the partner-built Common Room plugin tells Claude to fetch the `Me` object, which provides the user's title, role, personas and segments. Queries then default to the user's own segments, known as "My Segments", unless the user asks for a broader view. If you want results beyond your segments, say so in the request. The initial lookup of the account itself is handled differently: the skill searches for the Organization across the whole workspace and tells you when it isn't in My Segments.